**A settings link that lands on the wrong page in claude.ai**

Following the link for MCP tunnels and arriving at some other settings page points to a missing prerequisite. Confirm your Owner role, confirm that the organization is on the Enterprise plan, and confirm that its compliance configuration doesn't exclude tunnels. Should all of that check out, request MCP tunnels access from your Anthropic account team. An organization that has lost the use of tunnels shows another symptom, which is expected: archive and revoke are the only actions left. Both cases concern the **Tunnels** page in **Organization settings**.